Three shifts emerged when Anthropic and the research firm Material surveyed over 500 technical leaders in the United States about AI agents. Agents were moving from task automation toward strategic impact, from single-function pilots toward cross-functional deployment, and from incremental efficiency toward fundamental shifts in how work gets done. Anthropic described these shifts as showing a technology in transition in The 2026 State of AI Agents Report.